**I scripted a Claude Tag API sweep of every Bundle's allow entries for `api.example.com` and found none. Is our workspace-level block now airtight?**

Not yet. A block entry in a workspace's Bundle can be overridden, because in an Anthropic-hosted environment Bundles attached to the channel are checked first and can allow the host. An exact-name search misses several exceptions. Check all of these:

- Each Bundle's allow entries, including `*` and `*.example.com`, which match the host without naming it.
- Each Bundle's credentials, since a matching credential also lets a request through.
- Each channel's own Bundle, which you must open in claude.ai because the API can't read it.
- Each channel's environment, which controls some requests that domain entries don't cover.

The Claude Tag API is in beta and for Claude Enterprise organizations only.